`name`, `description` and `input_schema` make up a tool definition in the `tools` array of a Claude Messages API request. The `name` identifies the tool, the `description` says what it does, and `input_schema` describes its arguments using `"type": "object"`, a `properties` map and a `required` list. This raw JSON defines a weather tool with one mandatory string argument:

```json
{
  "name": "get_weather",
  "description": "Get current weather for a location",
  "input_schema": {
    "type": "object",
    "properties": {
      "location": {"type": "string", "description": "City name"}
    },
    "required": ["location"]
  }
}
```